**Worked example: leaving a refactor on Remote Control**

Dana, on a Team plan, has Claude Code an hour into a refactor in a terminal on her desktop computer. The task queries a database that exists only on that machine. She has to leave, and the desktop can stay on.

**Choosing.** Two facts point to Remote Control, the feature that lets her steer a local Claude Code session from a phone or browser. The work is already under way in a terminal, and from the terminal an existing session can't be pushed to the cloud. The task also needs something found only on her machine. With Remote Control, Claude never leaves that machine: her filesystem, MCP servers, tools, and project configuration remain available, and the mobile and web interfaces only provide a window into the local session.

**Checking access.** Remote Control works on Pro, Max, Ultra, Team, and Enterprise plans, and API keys aren't supported. Because Dana is on Team, an Owner must first have enabled the Remote Control toggle in Claude Code admin settings. The same requirement applies on Enterprise.

**Turning it on.** In the running session, she enters:

```
/remote-control
```

**Testing the choice before she goes.** Dana makes sure the computer will stay on, and she leaves the terminal open so that the `claude` process keeps running. Then she opens the session in the Code tab of the Claude app.

On the train, Claude asks which of two function names to keep. Dana answers from her phone, and the refactor continues on the desktop with the database still in reach.